`workload authorization grants are signed` is one of three things that each self-hosted Claude Managed Agents server must log after you configure workload authorization grants (beta, per-agent OAuth tokens) and restart. The other two are your `mcp.allowed_hostnames` list and `cma-server listening`. The restart is the last step of the operator's setup.